**Q: Permission error on `client.beta.memory_stores.create` while running the knowledge-wiki quickstart. What now?**

Talk to your organization's admin. The knowledge-wiki quickstart in anthropics/claude-quickstarts runs on Claude Managed Agents (beta), and its setup file, skill.md, says Managed Agents is enabled by default for API organizations. When `client.beta.memory_stores.create` or `client.beta.agents.create` returns a permission error, skill.md directs the user to ask the admin two things: whether Managed Agents was turned off for the organization, and whether the API key in use was restricted.

Missing beta headers are not on that list of things to check, since skill.md states that the SDK sends the beta headers itself.